**So `deployment_run.succeeded` means my scheduled agent finished its job successfully?**

It means less than that. In Claude Managed Agents (beta), `deployment_run.succeeded` says that a scheduled run created its session. It doesn't report how the session's work turned out. To follow that work, subscribe to session webhooks such as `session.status_idled`, or fetch the deployment run to get its `session_id`. SDK spelling varies: `sessionId` in Java, `sessionID` in PHP, and `SessionID` in C# and Go.

The counterpart, `deployment_run.failed`, means the scheduled run did not create a session. Fetch the deployment run to read the error details.